**Reviewing a PR that builds the Python client for Claude Managed Agents on Amazon Bedrock with empty parentheses. Did the author forget the credentials?**

They didn't. An empty constructor is the standard pattern in the Python SDK:

```python
from anthropic import AnthropicBedrock

client = AnthropicBedrock()
```

`AnthropicBedrock` finds credentials through the default AWS credential chain, so none need to appear in the code. What deserves your review is the environment the program runs in. It should supply an IAM role's credentials, have `AWS_REGION` set to a region where Claude Managed Agents is available, and leave `AWS_BEARER_TOKEN_BEDROCK` unset so that requests are signed with the AWS credentials. Claude Managed Agents is in beta on Amazon Bedrock.